**300k output beta: what's the header, and which models take it?**

The header is `output-300k-2026-03-24`. It is a beta, and it raises the limit to 300k output tokens on the Message Batches API, not on the synchronous Messages API. These models support it:

- Opus: Claude Opus 5.5, Claude Opus 5, Claude Opus 4.8, Claude Opus 4.7, Claude Opus 4.6
- Sonnet: Claude Sonnet 5.5, Claude Sonnet 5, Claude Sonnet 4.6
- Haiku: Claude Haiku 5.5

You need all three pieces together: a supported model, a batch request, and the header. For comparison, a synchronous Messages API call to Claude Opus 4.8 tops out at 128K output tokens.